A mobile team lead has six small, unrelated bugs collected in one Slack thread. Last time she worked through such a list, she copied each bug into a separate message by hand and lost track of which conversation held which fix.

Claude Tag, which lets a team work with Claude inside Slack, can do that splitting itself. She gives Claude the list of independent tasks in the channel thread and asks it to open one thread per task. Claude then posts a top-level message for each task in the same channel and does the work in the replies under that message. It also replies in the thread where she asked, with a link to each new thread. Her original thread ends up as an index: six links, each leading to the conversation where one bug is being handled.